The Zoom Probe SDK gets a short note of its own in the environment variables hub of the Zoom plugin for Claude, the `.env` key reference in anthropics/knowledge-work-plugins. The note reads: "Probe SDK core diagnostics do not require Zoom OAuth/Marketplace credentials." The statement is limited to the SDK's core diagnostics. The Probe SDK keys that the hub lists are `PROBE_JS_URL`, `PROBE_WASM_URL`, `PROBE_DOMAIN` and `PROBE_CONNECT_TIMEOUT_MS`.